**Worked example: two teachers, two closing messages**

This illustration follows the instructions in Anthropic's `k12-lesson-differentiation` skill, which turns one existing lesson into a teacher plan and three tier sheets for students below, at and above grade level.

*The first teacher* uploads a lesson, says nothing about her students, and picks "Go ahead and build it." Because she chose the full set, Step 5 (Output) runs immediately and in one turn. Claude never asked the R8 question, the skill's question about specific learner needs, so its first delivery message must include a statement along the lines of the skill's sample:

> "I didn't have details on specific learner needs, so I applied UDL defaults — sentence stems and a vocabulary glossary on all three tier sheets. Tell me about any multilingual learners or students with IEPs or 504 plans and I'll tailor further."

*The second teacher* mentions newcomer ELLs and picks "Quick draft first." For him, Step 5 runs in the turn he approves the draft. Since he already gave learner information, the defaults statement is skipped and Claude reflects what he said, as in the sample "the Below sheet builds in the sentence frames for your newcomer ELLs."

Both messages refer to the sheets by group name and give the association a single time, for instance Group A = below grade level. Both end by asking whether the teacher is satisfied with all four artifacts or wants changes. If either teacher requests a revision, the revised delivery asks the same question again. Step 6 marks the skill complete only when the teacher has confirmed satisfaction with all four documents.